Grace, a solutions architect planning a knowledge search for an engineering consultancy, has three ranked result lists to merge. She has only seen examples with two lists and wonders whether she must drop one.

She can keep all three. Reciprocal Rank Fusion (RRF), the rank-based merging algorithm in the multi-index RAG pipeline from the Claude Academy course on Claude with Google Cloud's Vertex AI, works regardless of how many search indexes are combined. A hybrid pipeline is therefore not limited to vector search and BM25.

The formula shows why:

```
RRF_score(d) = Σ(1 / (k + rank_i(d)))
```

`rank_i(d)` is the rank of document `d` in the i-th search result, and `k` is a constant, typically 60. A third index contributes a third ranking to the sum. Grace gives each index the same `search()` and `add_document()` methods and passes all of them to the `Retriever` class.